**How do I switch to Fable 5.2 in Claude Code?**

*Quick one: what's the command, and is it different behind Claude apps gateway?*

In most setups the `fable` alias gives you Fable 5.2. Run `/model fable` in a session, or select it at launch:

```bash
claude --model fable
```

Claude apps gateway sessions differ, because there the `fable` alias gives Fable 5. To get Fable 5.2 through the gateway, name it directly:

```text
/model claude-fable-5-2
```

Fable 5.2 requires Claude Code v2.1.321 or later, and a request for it from an older version can fail. Run `claude update` if you need to upgrade.